Automated review comments began appearing on a mobile app's pull requests, and the maintainer, Ivan, doesn't remember anyone setting that up. He would like a record of when the repository was brought in.

The Claude Compliance API has an activity for this: `claude_code_review_repository_added`, returned as the `ClaudeCodeReviewRepositoryAdded` object. It records that a repository was added to the organization-level Claude Code Review configuration. Ivan's administrator can request it from the activity feed:

```
GET /v1/compliance/activities?activity_types[]=claude_code_review_repository_added
```

Each entry includes `repo_owner` (the GitHub organization or user), `repo_name`, `config_id` for the repository configuration, `trigger_mode` for when review is triggered, and `actor`. Matching the owner and name finds the entry for Ivan's repository.